When a child is too light, too young, or otherwise outside what a label's chart includes, Claude Haiku 4.5 is instructed to say so and refer the person to their doctor or pharmacist, without borrowing a dose from any other chart. A label that says not to use the product gets the same response. Models such as Claude Sonnet 4.6 and Claude Fable 5.1 receive an equivalent referral rule, phrased as the label giving no dose for that age or weight. The instruction is part of each model's medication dosing block, the `<medical_guidance>` text for the system prompt.